# How to plan a multi-tab web agent with Claude's browser use tool

Suppose an agent must read a supplier's price list in one browser tab and enter the figures into an order form in another. These steps plan it on the Claude API.

**1. Confirm that the task never leaves the browser.** Reading page content, filling forms and working across tabs all happen inside webpages. For such tasks the browser use tool is a closer fit than the computer use tool, which operates an entire desktop.

**2. Declare the toolset.** Only the `tools` array of the request is shown here:

```json
{
  "tools": [{ "type": "browser_toolset_20260801" }]
}
```

Leave out `name`, because this entry doesn't take one. The same rule applies to the computer use entry, `{ "type": "computer_toolset_20260801" }`.

**3. Provide the browser.** The browser is under your application's control. Your code drives it and returns either screenshots or page state for Claude to work from.

**4. Know what Claude can call.** The toolset contains member tools, which are the individual operations Claude invokes. Several are page-aware, including `read_page`, `find`, `form_input` and `get_page_text`, and they sit alongside clicks and typing. As a result, Claude can address the order form's fields by element reference in addition to pixel coordinates.

**5. Switch off what the agent doesn't need.** The entry's `configs` field turns individual member tools off. If a variant of this agent should only read prices and never fill in a form, `configs` is the place to disable the member tools it shouldn't use. On the computer use entry, a field of the same name disables individual actions.